**Q: We have one shared Claude client with the fallback middleware on it. A single job needs the `fallbacks` request parameter, and it errors out before anything is sent. How do we run that job?**

Give that job a client that has no middleware and send the request from there. The other option is to drop `fallbacks` from the request and let the middleware do the retrying.

The `fallbacks` parameter and client-side fallback (the beta SDK middleware that retries a refused request on the models that you list) do the same job. The SDK does not accept both together. It raises an error saying that `fallbacks` isn't supported with the middleware, and it does so before the request is sent, which matches what you saw.